Priya runs IT operations at a logistics firm. Every Friday she screenshots her organization's Claude admin settings and compares them with last week's images to spot what moved. She misses things, and she never sees changes that were reverted midweek.

The Claude Compliance API activity feed replaces that routine. `GET /v1/compliance/activities` returns a paginated list of activities, and a settings change appears as a `ClaudeOrganizationSettingsUpdated` activity. Its `updates` array holds entries that name the changed setting in `type` and report `previous_value` and `current_value`:

```json
{
  "type": "product_feedback_enabled",
  "previous_value": null,
  "current_value": true
}
```

Both value fields are optional and nullable, so her script must handle a missing field as well as a null. A page can hold fewer than `limit` activities while more remain, so she keeps paging until `has_more` is `false`.